**Claude for Nonprofits plugin: required settings**

The Claude for Nonprofits plugin is installed by default for verified nonprofits and includes an AI use policy lookup skill. With it, staff can ask Claude "can I use Claude for this?" and get an answer drawn from the organization's own rules. The plugin depends on two things being turned on for the organization: Skills and Cowork. Cowork is the mode in which a person hands Claude a whole task and Claude works through it across their files and connected tools. This applies to nonprofits on Claude Team and Enterprise plans.